Stage managers at a regional theater want one assistant that shows where each answer came from. Their material is mixed: director's notes in paragraphs, the venue's technical rider as a PDF, and numbered lighting cues.

The citations feature of the Claude API ties each claim in Claude's answer to a passage in a supplied document, and all active models support it. It accepts three document types, and each fits one pile:

- **Plain text** suits prose such as the notes. The API chunks it into sentences, and citations give character indices counted from 0.
- **PDF** suits PDF files with text content, such as the rider. Chunking is by sentence, and citations give page numbers counted from 1.
- **Custom content** suits lists such as the cues. Nothing is chunked further, and citations give block indices counted from 0.

Each `document` block carries `"citations": {"enabled": true}`.